A one-line summary is due for the change log at a company that makes a marathon training planner: who can do what with the AWS key being shared with Anthropic?

The key policy for customer-managed encryption keys (CMEK) with AWS KMS answers it. Anthropic gets exactly three actions: `kms:Encrypt`, `kms:Decrypt` and `kms:DescribeKey`. All three go to a single IAM role:

```text
arn:aws:iam::915198916910:role/anthropic-cmek-client-us
```

Encrypt and decrypt sit in one statement, conditioned on the Anthropic organization ID, and describe sits in another. The broad `kms:*` grant goes only to the customer's own account, `arn:aws:iam::<AWS_ACCOUNT_ID>:root`, which keeps full admin control of the key.

When checking the policy, the developer compares the role against the ARN that Anthropic publishes in its documentation. A role ARN sent by email or chat should never go into the policy.